A self-hosted environment in Claude Tag might bypass Agent Proxy, the product's network layer. That matters for domain entries, the allow and block rules that a Claude Tag Bundle holds for hosts, because they need Agent Proxy in order to work. The environment is the sandbox Claude works in, and when its traffic goes around the proxy, the entries don't control that traffic. Admins using the Claude Tag API (beta, Claude Enterprise organizations only) shouldn't treat a Bundle's entries as a guarantee for a self-hosted setup.